Results may have significant gaps when brand discovery runs with no Google Drive, no Microsoft 365 and no Box connection, because brand documents frequently live on those primary file storage platforms. In that case Claude is instructed to tell the user so, suggest connecting Google Drive or SharePoint, and still go ahead with the platforms that are connected. The instruction belongs to the discover-brand skill of Tribe AI's Brand Voice plugin.